**The single-cell-rna-qc skill**

`single-cell-rna-qc` is a skill that gives Claude the ability to perform quality control on single-cell RNA-seq data. The checks follow scverse best practices. The skill relates to single-cell data processing, one of the common research and discovery use cases of Claude for Life Sciences, Anthropic's offering for life sciences researchers and organizations.